Under `ant apply`, the Anthropic CLI command for version-controlled Claude Platform resources, files follow a layout that is specific to each resource kind. The kind that a given file represents is inferred. Files may also reference one another by path. Beyond local use, `ant apply` has a setup for CI (continuous integration).